Picture a Claude API reply whose text quotes a line of dialogue and runs over several lines. A shell script that hunts for fields by pattern can fail here, since nothing limits which characters a JSON string holds, escapes included. That rules out `grep` and `sed` for the job. The dependable sequence is to capture the body with `response=$(curl -s ...)` and then query it with `jq`:

```bash
echo "$response" | jq -r '.content[] | select(.type == "text") | .text'
```